Users of a mobile book-club app complain that the sound goes wrong when their headphones disconnect mid-call, and Lena, a team lead, has to decide what to request from the developer who built it in Flutter. The Zoom plugin's Video SDK forum-questions reference, in Anthropic's knowledge-work-plugins repository, lists audio routing and device disconnects among the common Zoom Video SDK questions for React Native and Flutter. The others are camera and microphone permissions, native build issues, and background/foreground behavior. For these questions the reference's answer pattern is to gather information first. It says to ask for the platform version and the SDK wrapper version, and then for minimal reproduction steps and logs. Lena's message to the developer requests those four things.